**Surely adding one sentence to my agent's system prompt mid-session is harmless to prompt caching on the Claude API?**

It isn't. Editing the system prompt during a session invalidates the prompt cache, which depends on the prompt's prefix matching. Put the new sentence at the end of the conversation instead, by appending a system-role message to `messages[]`:

```
{"role": "system", ...}
```

Everything before that message stays the same, so the cached prefix remains intact. No beta header is required. The catch is model support: this works only on models that support mid-conversation system messages. If yours doesn't, place the instruction in a `<system-reminder>` text block within the user turn and still leave the original system prompt untouched.